**Support ticket and resolution: Priority Tier capacity draining faster than token counts suggest**

*Reported symptom.* A customer on the first-party Claude API holds a Priority Tier commitment, measured in committed tokens per minute (TPM). Their capacity falls about a tenth faster than their raw token counts. The workspace was migrated from the legacy US-only opt-out and defaults to `"us"` as its inference geo, the setting that decides where model inference runs.

*Cause.* The behavior is expected. A token consumed with `inference_geo: "us"` draws 1.1 tokens from the committed TPM, so 10,000 US-only tokens count as 11,000. Other pricing multipliers, such as prompt caching, affect the burndown rate in a consistent way.

*Related billing effects.* On Claude 4.6 and later models, US-only inference is priced at 1.1x the standard rate for input tokens, output tokens, cache writes and cache reads. For Claude Haiku 5.5, the multiplier also applies to the higher prices for prompts over 100,000 tokens. The customer runs Claude Managed Agents too: where an agent's model configuration pins `inference_geo` to `"us"`, model requests in that agent's sessions cost 1.1x.

*Option offered.* If the customer's data residency requirements have changed, the workspace can adopt global routing for better performance and availability. They would include `"global"` among the allowed inference geos and make `"global"` the `default_inference_geo`. Agents pinned to `"us"` don't follow the workspace default, so those pins need separate review.

*Follow-up questions.* Splitting traffic between geos adds no rate-limit headroom, because rate limits are shared across all geos. No third inference geo exists beyond `"us"` and `"global"`. Workspace geo, which governs storage at rest, is `"us"` only and can't be altered on an existing workspace.